Two divisions of a pet-food manufacturer are adopting Claude in the same quarter, and management wants to know whether they should connect the same way. The marketing division is building a brand-new slogan-testing tool and wants every feature within reach. The logistics division already has a committed spend with its cloud provider and wants a single bill.

They fit different routes. The first-party Claude API is best for new integrations, full feature access, and a direct relationship with Anthropic, which describes marketing's tool.

A cloud platform API, reached through AWS, Google Cloud, or Microsoft Azure, is best for existing cloud commitments, specific compliance requirements, and consolidated cloud billing. Logistics meets the first and third of those conditions. Because feature availability and timing vary by platform, logistics should verify the features it needs on that platform's page before committing.